**Q: A few of our Linux users have to log in to the same MCP server each time they open Claude Desktop. Aren't tokens saved?**

Normally they are. Claude Desktop stores a managed MCP server's OAuth tokens on the device, encrypts them with the operating system's secure storage, and refreshes them in the background before they expire.

In these cases it keeps the tokens in memory instead, so users sign in again at each app start:

* Linux without an unlocked keyring, in 20.10192.0 or later
* A Mac whose keychain can't be opened, in 20.12914.0 or later
* Windows while secure storage isn't available, in 20.12914.0 or later

Check whether the affected Linux devices have an unlocked keyring.